**The detect, resend, stay pattern for Claude refusals**

A developer-written retry on Claude Platform handles a refusal in three steps. The application first detects that the Claude model declined. Next, it sends the request to a second model. Last, it keeps the conversation on that second model for the remaining turns. The second step has a condition: a retry with no credit token can go to any model, while one that redeems fallback credit must target a permitted fallback model of the requested model, such as `claude-opus-5` for Claude Opus 5.5. The second model validates the retry like any other request.